**`store.search` in step 5 of the RAG flow**

`store.search` runs the similarity search in step 5 of the RAG (Retrieval-Augmented Generation) flow in the Claude Academy course "Claude with Amazon Bedrock". Here `store` is an instance of the custom Python `VectorIndex` class, and `user_embedding` is the numerical vector for the user's question. Called with `2` as its second argument, the method returns the two most relevant chunks, ranked by relevance, along with their cosine distance scores.

```python
results = store.search(user_embedding, 2)
```